**Finding out whether a newly registered telemetry destination answers**

Priya, a platform engineer, has just registered a telemetry destination for her organization. She would like proof that it responds, and her current plan is to stare at the receiving system's dashboard until something appears.

The Claude API has a direct check for this: the Test a Telemetry Destination endpoint, which belongs to the beta organization endpoints. She sends a POST request to this path, replacing `{destination_id}` with her destination's ID, which starts with `tdst_`:

```
POST /v1/organizations/telemetry_destinations/{destination_id}/test
```

The call sends one test span to the destination and reports the destination's answer. Priya reads the outcome from `result.type` in the response body, which is `success` or `failure`, because the HTTP status is 200 in both cases. If she runs the test again, she waits 10 seconds first, since an earlier request may be answered with status 429.